An art teacher streams close-ups of brushwork, and Rafael, who built the class page, has two questions. How can the frame adjust when the incoming picture changes size, and how can he display frame rate and quality for the stream?

Two events in the Zoom Video SDK for Web answer these. `video-dimension-change` fires when received video dimensions change and gives `width`, `height` and a `type` of `'received'`. `video-detailed-data-change` fires when video quality details change; it always gives `userId`, while `width`, `height`, `fps` and `quality` (a `VideoQuality` value) are all optional.

```typescript
client.on('video-dimension-change', (payload: {
  width: number;
  height: number;
  type: 'received';
}) => {});

client.on('video-detailed-data-change', (payload: {
  userId: number;
  width?: number;
  height?: number;
  fps?: number;
  quality?: VideoQuality;
}) => {});
```

Rafael resizes the frame from the first event and checks each optional field before showing it from the second.